**Decision guide: thread or no thread when a conversation uses async tools**

A message thread (a beta feature of the Claude Messages API, enabled with `message-threads-2026-08-12` and the `thread` request field) saves resending a long conversation. With async tools, whose calls can keep running and return a *late result* afterwards, three questions decide whether to use one.

**How long do the calls run?** Threads expire 5 minutes after their last request. A call that runs for minutes can outlast the thread, in which case delivering its late result produces a 404 and forces a replay of the whole conversation. An occasional replay is normal. If it would happen for most late results, send the conversation without `thread`.

**Does the thread accept late results?** Some threads do not, and the only way to learn that is the 404 `thread_not_found` on the continue request. Starting over in a new thread may not cure it: the new thread can also expire, and on certain threads every request with a later result fails the same way.

**Is a call running when compaction happens?** This case concerns a thread that sends the `compact_20260112` edit, which compaction at a token threshold permits on a thread in just one form. If an async call is still running at a `compaction` block, leave the thread for a while. Send the full conversation without `thread`, still including the `compact_20260112` edit, with the earlier messages kept and the block passed back after them. Return to threads once a later `compaction` block has a summary and no call is running at it, and begin the next thread from that block alone.